**A self-hosted session in the wrong organization**

When one organization is required and a Claude Code session belongs to another, a self-hosted environment reports the mismatch in these words:

```text
This session belongs to a different organization than required
```

The wording does not name a setting, so it helps to know which one the message relates to. In Claude Code, that setting is `forceLoginOrgUUID`.